**Isn't Claude text-only? I want a chart, and I assumed I'd have to build it somewhere else.**

Claude isn't limited to text. Plain text in the chat is the default, but Claude responds in whatever form the task calls for, which can also be an inline visual, an artifact (a work product opened beside the chat), a downloadable file or a ready-made card. For your chart, an inline visual may be what you want. Inline visuals are diagrams, charts and interactive explainers drawn inside the response itself, next to the words. Ask "chart this data" or "show me how this works" and the visual appears there. Ask for the thing you actually need, and then steer what Claude makes.